`traces/<id>_rep<k>.json` is the transcript file for one case and repetition in an eval built with the `/claude-api build-eval` command for a Claude-powered app. It holds a JSON list of turns, each with a `role` and `content`. This trace records a stock-quote exchange with one tool call:

```json
[
  {"role": "system", "content": "You are a helpful trading assistant."},
  {"role": "user", "content": "What's AAPL trading at?"},
  {"role": "tool_call", "name": "get_quote",
   "content": "{\n  \"symbol\": \"AAPL\"\n}",
   "thinking": "Need the current price."},
  {"role": "tool_result", "content": "{\"price\": 187.42}"},
  {"role": "assistant", "content": "AAPL is trading at $187.42."}
]
```